A formula that points to an invalid cell reference shows `#REF!` in Excel, and one that divides by zero shows `#DIV/0!`. When the data type in a formula is wrong, the cell displays `#VALUE!`, while an unrecognized formula name produces `#NAME?`. These four codes and their meanings make up the list of common errors to fix in the xlsx skill, the spreadsheet skill used by the agent in the excel-demo of the anthropics/claude-agent-sdk-demos repository.